The target model is the one on which a preserved-thinking test slice must be captured. On Claude API models with preserved thinking, such as Claude Fable 5.2, Claude Mythos 5.1 and Claude Haiku 5.5, a thinking block's `signature` records the conversation that produced it. A block minted by a model without the feature has no such record, so replaying that capture can never reveal a prefix break. Check the model ids that the replay script `drop_block_probe.py` prints for the capture.